**Claude asked for a calendar lookup, so who performs it?**

A scheduling assistant built on Claude Platform needs to know which meeting slots are open. Claude can ask for the lookup, but it does not carry it out. The application's own code runs the calendar function and sends the result back to Claude. This arrangement, in which Claude requests and developer code executes, is how custom tools work.